**Q: We spend on TikTok ads every week. How does that show up in the marketing-monday brief, and does it get added to our CRM leads?**

TikTok Ads supplies the paid layer of the marketing-monday skill in Anthropic's Small Business plugin. Its data arrives in Step 1 through `growth-pulse`, the skill that checks whether the growth engine is working. You see last week's spend, results, and cost per result beside the sales trend. Those numbers are not added to your CRM leads. The skill reports them as the platform's own claim, placed next to the CRM's lead count, and the two are never blended. You read what TikTok says it produced and what the CRM recorded as separate figures.